**Q: From what I can tell, the SigV4 vectors in Anthropic's sandbox-runtime repo all share one set of credentials, region, service and timestamp. Correct?**

Yes. Every vector in the `aws-sigv4-suite` fixtures of anthropics/sandbox-runtime is signed with the same inputs, so none of these values changes from one directory to the next:

- Credentials: the suite's fixed example pair, `AKIDEXAMPLE` / `wJalrXUtnFEMI/K7MDENG+bPxRfiCYEXAMPLEKEY`
- Region: `us-east-1`
- Service: `service`
- Date: `20150830T123600Z`

The service name is literally the word `service`. The credentials belong to the official AWS Signature Version 4 test suite, `aws-sig-v4-test-suite`, of which the Anthropic Sandbox Runtime (srt) fixtures are a subset vendored from boto/botocore.